Conversion tracking, linking meeting participants to a developer's own user database, recognizing one user across several meetings, and analytics and reporting are four jobs that share one mechanism in a web application built on the Zoom Meeting SDK. The Zoom plugin for Claude, published in Anthropic's knowledge-work-plugins repository on GitHub, names all four as use cases for the tracking ID, an identifier set when a user joins a meeting.